**Q: I'm new to Vercel's Chat SDK. I assumed the JSX card in Anthropic's Managed Agents chat quickstart gets drawn by the SDK in the browser, the same way it does in Slack. Is that right?**

No. On Slack the card's JSX renders natively as Block Kit, and on Teams as Adaptive Cards, but the Chat SDK web adapter has no card renderer in v1. It sends the card's `fallbackText` instead. The Chat SDK × Claude Managed Agents quickstart (`managed-agents/chat-sdk` in anthropics/claude-quickstarts) works with that limit by making the fallback a fenced ```` ```card ```` block of JSON. The page's own code in `web/app.tsx` then renders that fence as a styled card. One post therefore has two renderings: native JSX on Slack or Teams, and the JSON fence on the web.